**The telecom and entertainment verticals of Claude Commerce Agents**

`examples/telecom/` is the fictional ACME Mobile demo in Anthropic's commerce-agents repository. Customers on its storefront see account context, a plan matrix and server-authored fee disclosures; staff on its portal get plan mix, price moves that state the lines affected, and protected regulated fees. `examples/entertainment/` is the fictional ACME Tickets. Its storefront covers timed holds, waitlists, transfers, a venue map and all-in fee disclosures, and its portal covers event pacing, hold releases that add real capacity, and fee-preserving price moves.